An e-commerce tooling vendor has one onboarding checklist and two accounts that don't fit it. A storefront builder plans to put Claude in front of its own merchants. A second account uses the vendor's automatic photo-caption feature, which has no text box, so nobody using it can prompt the model.

The vendor offers Enterprise Frontier Safeguards (EFS), currently in beta, on Claude Models on Google Cloud (Google managed). The standard EFS onboarding steps cover a new end customer who uses the platform's product and bucket, and both accounts fall under special cases that change those steps.

When an end customer serves Claude to customers of its own, as the storefront builder will, the platform follows the customer eligibility rules. When the people who use the platform's product can't prompt the model, as with the captions, it follows the separate rules for those products.